A podcast producer has hired a developer, Aiko, to sort what arrives from a live Zoom session into separate bins: sound, camera pictures, shared slides, spoken words as text, and typed messages. Aiko needs a way to tell the incoming messages apart.

Zoom RTMS gives each kind of media its own number in RTMS_MESSAGE_TYPE, the enum of message kinds documented in the partner-built Zoom plugin for Claude. All five travel from server to client:

| Value | Name | Contents |
|---|---|---|
| 14 | MEDIA_DATA_AUDIO | Audio data |
| 15 | MEDIA_DATA_VIDEO | Video data |
| 16 | MEDIA_DATA_SHARE | Screen share data |
| 17 | MEDIA_DATA_TRANSCRIPT | Transcript data |
| 18 | MEDIA_DATA_CHAT | Chat data |

Aiko routes on that number. The shared slides arrive as 16, apart from video at 15, and the transcript at 17 is separate from chat at 18.